**Graph 403 from the M365 tools. Why?**

*Claude Desktop on 3P, local Microsoft 365 connector. Some tools return a permission error or `403`.*

A tool needs a scope (a Microsoft Graph permission) that it isn't getting. There are two possible causes:

1. The scope isn't consented on the Microsoft Entra app registration that you created for local mode.
2. The connector's managed configuration entry has an explicit `scope` list, and the list excludes that scope.

Add the scope in both places, the app registration and the entry's `scope` list, and grant admin consent. Spell the scope name exactly, because an unrecognized name in `scope` makes Claude Desktop reject the whole entry. The connector records Microsoft Graph errors in `mcp-server-office365-builtin.log`, in the Claude Desktop logs directory.